Staff at a healthcare data processor have months of spreadsheets and reports sitting in their Claude conversations, with no copies anywhere else. The Primary Owner of their Claude Enterprise organization intends to enable HIPAA on Friday.

Some files may not be available after HIPAA is enabled. Before going ahead, the Primary Owner should ask members to save any files they need from three places: chats, Cowork tasks, and Claude Code cloud sessions. The saving has to happen first, because enabling HIPAA and accepting the Business Associate Agreement (BAA) can't be reversed from organization settings. A message to all members ahead of Friday that names those three places gives analysts, Cowork users, and developers time to keep their own copies.